A marketing manager at an online retailer keeps her customer data and campaigns in Insider One. She already works with Claude during the day and would like to ask about that data in ordinary sentences, the same way she would ask a colleague.

The Claude marketplace lists a plugin called Insider One for this purpose. Its one-line description reads "Query Insider One CDP and APIs using natural language." In other words, the plugin lets her put a question in plain words, and the question is directed at the Insider One CDP and at Insider One's APIs. The listing page has an "Add to Claude" button, which is where she starts. The listing calls the underlying connection Insider MCP.